Mid-Ohio Food Collective, the Ohio food bank that makes FreshTrak, has two examples in Anthropic's case study of staff in other roles building software with Claude. A technical support team member, working through Slack, had her first pull request go into production in under 12 hours. A business analyst's food bank visit became a working prototype over one weekend, and it started with a Claude voice mode conversation on his drive home.